**New to the Zoom Video SDK here. I want to see my cloud recordings and clean some up, but I don't want to wipe a whole session's worth by accident. Which calls do what?**

For viewing, `GET /videosdk/recordings` lists the cloud recordings of an account, and `GET /videosdk/sessions/{sessionId}/recordings` narrows the list to one session. Deletion comes in two sizes, and the difference is whether the path ends in a recording ID. `DELETE /videosdk/sessions/{sessionId}/recordings` deletes that session's recordings, which is the broad action you're worried about. To remove just one recording file, include its ID: `DELETE /videosdk/sessions/{sessionId}/recordings/{recordingId}`. The operation IDs in the Zoom Video SDK API reflect this, with `recordingDelete` for the session-wide call and `recordingDeleteOne` for the single file.